An IT administrator gets a message from the sales director: the team wants to mention Claude in Slack threads and have it post answers there. She needs to know where to turn this on and where to read up first.

The feature is Claude Tag, Anthropic's product that brings Claude into chat tools like Slack, and two addresses cover her needs. Claude Tag is set up for a workspace at claude.ai/admin-settings/claude-tag. More information about it is at claude.com/docs/claude-tag. The domains differ: setup is on claude.ai, and the documentation is on claude.com.

Before starting, she should confirm the company's plan. As of August 28, 2026, Claude Tag was in public beta and available on Team and Enterprise plans, on Anthropic's first-party service.